Cleaning datasets, iterating on visualizations and deriving insights directly within API calls are the tasks of a data analyst, and Anthropic says Claude can take on that role instead of only writing code. What makes this possible is the ability to run Python in a sandboxed environment and return computed results and data visualizations. The Anthropic API feature that provides it is the code execution tool, one of the beta features Anthropic announced with Claude Opus 4 and Sonnet 4 on May 22, 2025.